Lena, a technical writer, had Claude Code draft `guide.md` in the morning. Over lunch she polished the wording in her own editor. Now she wants to roll back some of Claude's afternoon code changes by returning to a late-morning prompt.

Her polish is at risk. When Claude has used its file editing tools on a file in the conversation, restoring code can discard changes made to that file after the selected checkpoint (the restore point for that prompt). This covers her manual edits and edits from another session alike.

Lena should commit `guide.md` or copy it somewhere herself first, then run `/rewind` and choose **Restore code**. Her other drafts are unaffected, because files that Claude's file editing tools didn't touch stay as they are.